Ravi notices that his sales-onboarding service asks Zoom for fresh credentials before every single call, even calls made seconds apart. He wonders whether the earlier credentials could be reused.

They can. The Zoom plugin's "User and Meeting Creation Chain" guide recommends caching access tokens, since the tokens are valid for 1 hour. An access token is the value sent in the `Authorization: Bearer` header of each API request. The guide obtains one through Server-to-Server OAuth:

```javascript
async function getAccessToken() {
  const credentials = Buffer.from(
    `${process.env.ZOOM_CLIENT_ID}:${process.env.ZOOM_CLIENT_SECRET}`
  ).toString('base64');

  const response = await axios.post(
    `https://zoom.us/oauth/token?grant_type=account_credentials&account_id=${process.env.ZOOM_ACCOUNT_ID}`,
    null,
    { headers: { 'Authorization': `Basic ${credentials}` } }
  );

  return response.data.access_token;
}
```

This helper requests a token on each call and stores nothing. Ravi keeps the returned token, reuses it during its 1-hour validity, and calls `getAccessToken` again when it expires.